A team on a Claude Enterprise plan that has spent 75% of its shared monthly amount before the 20th of the month is a candidate for an increase, and 50% more is the raise to consider for its pooled group budget (beta). Repeated requests for more from users call for a different fix: a higher member monthly limit. To see how many such requests there are, an admin checks Review requests.